**Briefing: Questions About the Commercial-Legal Playbook Step**

This briefing covers Part 2 of the cold-start-interview skill, which configures the commercial-legal plugin in Anthropic's claude-for-legal repository. Part 2 captures the playbook, meaning the team's contract positions and fallbacks.

**Is the playbook mandatory?**
No. It takes about 3-4 minutes and users may skip it to try other commands. The review skills (vendor-agreement-review, NDA triage, SaaS MSA review) then rely on defaults and announce when they meet an unset position. Building it lets them apply the team's own positions instead of generic ones.

**Where do the answers go to work?**
They feed /review and /review-proposals. Contracts are diffed against the recorded positions by the review skills, while the playbook-monitor raises proposals when actual practice drifts from what the team stated.

**Why does AI/ML training get special handling?**
In the skill's words, it is "the fastest-moving clause in SaaS contracts right now and every vendor has a default." A team with no position gets that default.

**Can a team give one blanket answer on it?**
The skill says a lone "Hard no / case-by-case / don't care" is not enough. The review skill applies a seven-point sub-checklist, so all seven dimensions need their own playbook position.

**What happens for a team that both sells and buys?**
The sales side is built first, in a single run written to `### Sales-side playbook`. Purchasing comes afterward through a separate command:

```
/commercial-legal:cold-start-interview --side purchasing
```

**And for a team on one side only?**
Part 2 runs a single time and fills the matching subsection. The unused subsection is left with its placeholder pointer.